**What Claude Desktop 19.9903.0 and 19.28495.1 are minimums for**

Two version numbers matter when devices running Claude Desktop on 3P (third-party inference) are prepared for the Anthropic-operated API billed through Google Cloud. Version 19.9903.0 is the floor for using the provider at all, while 19.28495.1 is the floor for in-app Google sign-in, and all devices should reach it before that sign-in method is rolled out. The organization also needs a Google Cloud project set up for the service, which is Claude Models on Google Cloud (Anthropic managed).